**Is one new `user` message per batch of tool results the right pattern for async tools?** *My Messages API loop appends every batch and never looks at what came before.*

Only sometimes. With async tools on the Claude Messages API, check the end of the history first. If Claude has responded since your last results, the new batch gets its own `user` message. If Claude hasn't, the batch belongs inside the existing results message.

Merging also replaces. Suppose the last message holds a running result (a `tool_result` with `"status": "running"`) for a test run, and the final result for that call is now ready. With no response stored in between, the final result takes the running result's place in that message. Match the two by `tool_use_id`.